An extension that is missing from the usual examples, which include `.py`, `.csv`, `.md` and `.zip`, does not rule a file out for a Claude Managed Agents (beta) session. Those extensions stand for broader groups, namely source code, data files, documents and archives, with binary files as a fifth group. None of them marks a boundary, because the agent can work with any file type mounted in its sandbox.